Automated safety monitoring is the set of Anthropic systems that check prompts and responses for misuse. It runs in every workspace that uses Anthropic-managed storage or Enterprise Frontier Safeguards, the offering in which an organization brings its own storage and does its own review. Workspaces on Legacy ZDR (Zero Data Retention) are the exception and are not monitored this way. The check is fully automated, so no person sees the content at this step. It generates no `anthropic_access` event, which is the record Access Transparency gives when someone at Anthropic views data.